**`disableBypassPermissionsMode`**

`disableBypassPermissionsMode` is a Claude Desktop on third-party (3P) configuration key that removes bypass permissions mode from Code sessions, where Code is the embedded Claude Code interface. It is one of two controls over permission modes that an administrator has when setting limits for sessions. The other is configuring Auto mode. The key is set where the devices get their configuration.